The support messenger, located in the corner of the page in Claude Academy, is where learners report a lesson's code sample that doesn't run, for instance one that uses a deprecated flag. The report should include three things: the course, the lesson, and the code sample itself. It is passed on to the content team. The learner can finish the course without waiting for a fix.